An event producer wants Claude to build his portfolio site and starts typing his career history from memory into the chat. Halfway through he notices he is leaving out dates, clients and the details that made his best jobs stand out.

Uploading files is the better route, because Claude needs information on his professional background to create a site that authentically represents his work. The required context is material that captures his professional story: a resume as a PDF, project descriptions as a PDF with 3-5 detailed examples of his best work, and any other achievements he wants to highlight. He picks four events, writes each one up in detail, attaches that PDF along with the resume, and tells Claude in the prompt to build the portfolio site from the uploaded files.